An operations group led by Naledi hosts an on-call agent at a public address. It must react quickly to production incidents, but the group does not want a connection held open around the clock for each alert it watches.

Webhook delivery in the Model Context Protocol Events extension gives low latency without a held connection. As designed in SEP-3415 (created 2026-10-05, Final), the client calls `events/subscribe` to register an `https` callback URL, and the server POSTs signed events to it under a TTL that the client refreshes.

Two conditions apply. The MCP server has to make outbound HTTP requests. The client, or a proxy acting for it, has to expose a reachable endpoint. Naledi's agent meets the second condition, so she confirms through `events/list` that the incident event type advertises webhook, since no mode is mandatory.